Early access on the Claude API can be requested on the request itself. A developer who wants a new model capability or an experimental feature that hasn't reached the standard API yet adds the header for it. Charging usage to a customer's own Claude organization through Linked billing, part of Claude Platform OAuth, works this way: requests that send `billing_policy` include `user-profiles-billing-2026-10-01`. Headers that serve this purpose are called beta headers.